Tomás administers software for a catering business. Two planners are moving to another branch, and their manager would like a list of the claude.ai chats they started this year. Tomás wants only those two people in the result, not the whole company.

`GET /v1/compliance/apps/chats`, the List chats endpoint among the Claude API's compliance endpoints, supports per-user listing. He passes the planners' IDs in `user_ids[]` (up to 10 per request), adds a `created_at.*` filter for the date range, and leaves `order_by` at its default of `created_at`.

```http
GET /v1/compliance/apps/chats?user_ids[]=<user_a>&user_ids[]=<user_b>&created_at.gte=2026-01-01T00:00:00Z
```

Dropping the time filter altogether is also valid. He avoids update-time options here: `user_ids[]` with `order_by=updated_at` is rejected, and `user_ids[]` with `updated_at.*` filters is deprecated and rejected after 2026-09-22.